# Troubleshooting: network failures in the Chat sandbox (Claude Desktop on 3P)

This entry covers Chat in Claude Desktop on third-party (3P) when advanced file analysis, the sandbox in which Claude runs code on attached files, cannot reach the network.

**Check the version first.** Network access from the sandbox needs Claude Desktop 2.42304.0 or later. Updating is enough: after the update, commands can reach the hosts in the `allowedEgressHosts` configuration key without a change to the configuration, and that includes conversations that already existed.

**Symptom: the device is updated, but Claude says the sandbox has no network access.** If this happens in an existing conversation, have the user start a new conversation.

**Symptom: `pip install` prints `Tunnel connection failed: 403 Forbidden`.** This is pip's wording for a request to a host that isn't allowed. The underlying response is `403 Forbidden`, and it carries the header `X-Proxy-Error: blocked-by-allowlist`. Compare the host that the command needs with `allowedEgressHosts`.

**Symptom: every host is blocked.** See whether `allowedEgressHosts` is unset or empty. In either state no host is allowed. A command-line tool added by a plugin may keep working, because it can reach the hosts that its plugin declares.

**Symptom: a private mirror is listed, yet installs still fail.** Package managers contact their default index, so the command has to name the mirror, for example through pip's `--index-url`. A mirror install needs both parts: the host in the list and the mirror in the command.

Before adding hosts, keep in mind that sandbox commands run without an approval prompt by default, can upload readable data to any listed host, and can run what they download from one.